Olu writes a Claude Code plugin that tidies a teammate's setup by editing their keyboard shortcuts and project configuration. On company machines the edits are refused.

Under Claude Code's sec-default mod, a person's mod (a hook-based plugin) writes no settings file: not a person's, a project's, the local one, or `keybindings.json`, which is held as the user file is. That covers `$.fs.write` and the mod's own Write or Edit. It also may not remove, move or replace a settings file, a folder that holds one, or any link while a settings file is reached by a link. It may not run a process, command or script call that names one. There are two exceptions: an allowed command under way, and the user file under `allowModsToWriteUserSettings`.